**SDK `query()` cleanup in Claude Code 2.1.101**

`query()` in the SDK was improved in Claude Code 2.1.101 (April 10, 2026) to clean up its subprocess and temp files in two situations. One was when consuming code used `break` to leave a `for await` loop. The other was when the consumer used `await using`. Both constructs are JavaScript/TypeScript syntax.